`parentUUID`, the Zoom Apps SDK property holding the original meeting's UUID, is set in breakout rooms but is null in the main room. Because of this, the examples in the Zoom plugin's breakout room guide fall back to `meetingUUID`, the current room's UUID, whenever `parentUUID` has no value. The `context` object that carries `parentUUID` comes from `zoomSdk.getMeetingContext()`.

```javascript
const { meetingUUID } = await zoomSdk.getMeetingUUID();
const context = await zoomSdk.getMeetingContext();
const parentUUID = context.parentUUID || meetingUUID;
```